**On our locked-down network, Web Fetch fails in Code sessions even for sites the machine can reach. What's going on?**

In Claude Desktop on third-party (3P), Web Fetch in Code sessions checks each domain against Anthropic's blocklist, and it fails if it can't reach `api.anthropic.com`. On a network that blocks that host, the fetch fails even when the target site is reachable.

To let Web Fetch work there, set `skipWebFetchPreflight` to `true`. Be clear about what that changes: pages are then fetched without the check against Anthropic's blocklist. This setting is separate from the offline deployment settings for updates (`disableAutoUpdates`) and the model catalog (`modelCatalogEnabled`, `modelCatalogUrl`), so those won't fix Web Fetch.